Omar, a game studio's only backend engineer, has just installed a plugin for his AWS work and is hunting for a command that turns it on. He needs a function that processes messages from a queue.

With the AWS Serverless plugin from the Claude plugin marketplace, the skills activate automatically based on context, so he only has to describe the task. The plugin's listing offers these example prompts:

- "Create a new Lambda function triggered by an SQS queue"
- "Deploy my serverless app using SAM"
- "Set up an EventBridge rule to route events to my Lambda"
- "Build a durable function workflow with retry and checkpoint logic"
- "Help me debug cold starts in my Lambda function"

The first prompt matches Omar's queue task as written. The others show the same approach for deployment, event routing, durable workflows and debugging.